**Our S3 bucket for Enterprise Frontier Safeguards already has its own KMS key. A colleague says the workspace must have a customer-managed key too. Is that right?**

Your colleague is overstating it a little. For a workspace that uses customer-owned storage, the Enterprise Frontier Safeguards (EFS) beta feature that keeps Sealed Safety Data in your own bucket, a customer-managed key is strongly recommended by Anthropic. It is not a requirement, so the workspace can use your bucket without one.

Keep the two keys apart in your planning. The bucket has its own KMS key, which you create along with the bucket. The workspace's customer-managed key is something in addition to that, and it's worth learning what it adds before you decide either way.